**Failed refresh handling in Linked billing**

Failed refresh handling for Linked billing (Claude Platform OAuth, beta) rests on one question: did the customer's refresh token get to `auth.claude.com` and get used? If the request couldn't reach the server, a connect timeout included, the token wasn't sent and you can send it later. Nothing was revoked after these responses either:

- `429`: wait, then resend.
- A `503` refusal, meaning a `retry-after` header plus top-level `"type": "error"`: wait, then resend.
- Any other `4xx` apart from `invalid_grant`: fix the cause, then resend.